A wedding-planning marketplace is about to connect its bucket to a Claude-based vendor-matching chat. Its lead developer asks a narrow question: can the role that puts data in also fetch objects or remove them?

It can do neither. In the Terraform setup file for an Enterprise Frontier Safeguards (EFS) customer-held Amazon S3 bucket on Claude Platform, the `ingest` role is how Anthropic writes retained data. Its policy, `anthropic-ingest`, allows three S3 actions: `s3:PutObject`, `s3:AbortMultipartUpload` and `s3:ListMultipartUploadParts`. They apply under `slab/`, `media/`, `safeguards-data/slab/` and `safeguards-data/media/` and nowhere else.

The policy also allows `kms:GenerateDataKey` and `kms:Decrypt` on the bucket's key, restricted by a `kms:ViaService` condition so that the key is usable only through S3. No `s3:GetObject` or delete action appears in it.